**The Protocol Foundation step of Anthropic's clinical-trial-protocol skill**

Anthropic's anthropics/healthcare repository on GitHub contains a Claude Code skill called clinical-trial-protocol, which drafts preliminary clinical trial protocols for medical devices and drugs. One of its subskills is "Step 2: Clinical Protocol Foundation", defined in `references/02-protocol-foundation.md`. It produces a formal title page and Sections 1-6 of a clinical study protocol, a framework that includes compliance statements, the study summary, the introduction, objectives, design and population criteria.

The skill has a waypoint-based architecture, and a waypoint is a file kept in the `waypoints/` directory. Step 2 has three prerequisites:

- `waypoints/intervention_metadata.json`
- `waypoints/01_clinical_research_summary.json`
- at least one protocol template, a `.md` file, in the `assets/` directory

The two JSON files supply the substance of Sections 1-6. The intervention metadata gives the intervention's type and name, its indication and any initial context. The clinical research summary, produced in Step 1, contributes similar trials, FDA guidance, disease background and a recommended design. The selected template governs how this material is arranged and which regulatory requirements it follows.

In order, the subskill reads the metadata and research summary, reads the NIH template and shared guidance, generates the title page with its regulatory identifiers, and synthesizes content for Sections 1-6 that is specific to the intervention. It finishes by writing the title page and six sections to a newly created waypoint file and by creating a protocol metadata tracking file. The skill's README states that the resulting protocols are preliminary and do not constitute official FDA or IRB determination or approval.